**Q: I've always committed config files to Git with credentials inside, since it makes setup easier for teammates. Fine to do the same with our Claude API key?**

Anthropic advises against it: avoid keeping a Claude API key in version control. Leave the key out of the committed config file and store it somewhere secure instead, such as a secrets management system. If the key is already in your repository and you suspect it may be compromised, revoke it immediately. Log into the Claude Console, open platform.claude.com/settings/keys, click the three-dot menu next to the key, and select "Delete API key." Then use "Create key" on that page to generate a new one, and keep it out of the repository.